**I assumed load tests in the MCP Inspector were a browser-only thing. My build box has no browser. Am I stuck?**

No, the browser is just one of three options. The MCP Inspector runs load tests from the web client, from the CLI client, or from `mcpdo`. The web client is the default graphical inspector, started with `npx @modelcontextprotocol/inspector`. The CLI client, started with `npx @modelcontextprotocol/inspector --cli`, is the scriptable, machine-readable client made for CI, shell pipelines, and coding agents, which suits a machine with no browser. The third route, `mcpdo`, is an experimental connection client installed by the same package; it connects to a server once and keeps that connection open across many commands. Both concurrent and sustained load are supported.